Claude Code's Bash sandbox, in which the operating system limits where Claude's shell commands can write, can fail writes to some configuration files even inside your working directories. These files include `.claude` settings files, `.mcp.json`, `.git/hooks`, `.git/config`, `.zshrc`, `.vscode`, `.idea`, and most of `~/.claude`. This command is an example, since it writes to `.git/config` and can fail when sandboxed:

```bash
git config user.name "Your Name"
```

Edit such configuration files yourself, outside Claude Code.